**What a saved plugin endpoint looks like in Claude Code settings**

Suppose you use a plugin called `deployer` from the `acme-tools` marketplace, and its configuration dialog asks for a non-sensitive option named `api_endpoint`. You answer `https://api.example.com`. Claude Code records the answer in your user settings under the ID `deployer@acme-tools`, inside an `options` object. The top-level key that wraps the entry is `pluginConfigs`:

```json
{"pluginConfigs": {"deployer@acme-tools": {"options": {"api_endpoint": "https://api.example.com"}}}}
```